**One request fewer when a conversation is summarized**

Getting a conversation summarized used to cost TypeScript and Ruby tool runner code an additional call from the client to the Claude API. That mechanism, client-side compaction, is gone from both SDKs in their releases for API version `2026-10-21`. The API now does the summarizing on its own side, with no such added call, and the feature that provides this is named server-side compaction.